`/honeycomb-setup` is a command included in the Honeycomb plugin from the Claude plugin marketplace. It sets up the Honeycomb MCP server connection for Claude Code. That server is the one the plugin's observability skills, agents and workflows are designed to complement.

```
/honeycomb-setup
```